A jump in connector calls on November 9, 2026 does not necessarily mean heavier use. Organizations that run Cowork sessions in the cloud, in Anthropic-managed environments, see the count rise that day because most successful cloud-session calls were left out earlier. History is not restated, so before-and-after totals aren't comparable. Separately, the newest available day may be understated until one more day of data comes in. The field involved is `connectors_used_count`, found in `cowork_metrics` and `chat_cowork_unified_metrics.sessions` in Claude Enterprise Analytics API user activity.